After lowering effort on the part of an application that classifies support tickets, a team sees its Claude API cost per task fall while fewer tickets get the right label. The correct response is to undo the change and record why, since savings bought with accuracy are not an optimization. The evidence must come from the eval for ticket classification itself, with pass rate placed beside cost per task. This check is the keep-or-revert decision, made for each cost lever.